**I've double-checked that our plugin is in `allowedChannelPlugins` and that channels are enabled, yet Claude Code won't register it as a channel. What else can block an approved plugin?**

Look at the MCP protocol revision that its server negotiates. A channel is an MCP server that pushes events into a running Claude Code session, and one that negotiates MCP protocol revision 2026-07-28 fails to register even when it appears on your organization's list. Being named in the `allowedChannelPlugins` managed setting allows a plugin to register but doesn't override this condition. Channels are still a research preview feature, and their protocol contract may change based on feedback.